A Contributor, in the Model Context Protocol (MCP) governance model set by SEP-932, is any individual who files issues, submits pull requests or participates in discussions. The role needs no formal membership and no approval. It is the first level of the hierarchy, below Maintainers, Core Maintainers and Lead Maintainers. SEP-932 is a Specification Enhancement Proposal created on 2025-07-08 and kept as a historical record, so later changes are not reflected in it.